Harmlessness screens and input validation are two methods for mitigating jailbreaks in a Claude customer support chatbot. A jailbreak is a case of a user exploiting model vulnerabilities to generate inappropriate content, and these methods aim to prevent it. They are examples of suitable methods, and they form part of the guardrails that strengthen a deployed chatbot.